A sponsor preparing a first study in critically ill patients worries that the FDA will halt it before enrollment. The clinical-trial-protocol skill in Anthropic's anthropics/healthcare GitHub repository has Claude assess this clinical hold risk for the IND (Investigational New Drug application) under 21 CFR 312.42, using six questions.

Five factors rate as high risk in the skill's table: a novel mechanism of action with limited precedent, preclinical toxicology concerns that remain unresolved, animal studies inadequate for the proposed dose or duration, CMC concerns (manufacturing, stability or quality issues), and a design with unsafe dose escalation or inadequate monitoring. The sixth, a vulnerable, pediatric or critically ill population, rates moderate-high, and it applies to this sponsor. The skill then calls for a clinical hold risk mitigation plan. Its assessment is preliminary and not regulatory advice.